**Documentation Maintenance practices**

Documentation Maintenance is a list of five practices that the plugin-dev command-development skill recommends for Claude Code slash commands. "Version everything" tracks what changed when. "Deprecate gracefully" warns users before features are removed. "Migration guides" help users upgrade. "Archive old docs" keeps old versions accessible. "Review regularly" makes sure that the docs match reality. The skill lives in the plugin-dev plugin of anthropics/claude-plugins-official.